Four requests reached Priya, a product lead at a software agency, in the same week. One client wants automated jobs on its own Zoom account, another wants a subscription web product that Zoom users sign into, a third wants a lobby kiosk, and a fourth wants a chat assistant. She has to tell each team how its app should get Zoom access.

The Zoom plugin for Claude, in Anthropic's knowledge-work-plugins repository, includes an OAuth flows guide that pairs each Zoom flow with a use case. Server-to-Server (S2S) OAuth fits backend automation, so it goes to the first client. User OAuth fits SaaS apps for other Zoom users. Device Flow fits TV and kiosk apps, meaning devices without a browser. The Chatbot flow fits chat bots, and the guide restricts it to Team Chat bots only.